**We're close to shipping our Android app with Zoom meetings embedded. Can I just trust the SDK and API names I wrote down months ago, or should I look them up again?**

Look them up again. The Meeting SDK Android preflight runbook in the partner-built Zoom plugin for Claude (in anthropics/knowledge-work-plugins) warns that SDK and API names can drift by version. Its advice is to validate the current names against the docs or raw docs before a release. The runbook lists the official Android documentation at https://developers.zoom.us/docs/meeting-sdk/android/ and https://marketplacefront.zoom.us/sdk/meeting/android/index.html, along with raw docs paths such as `raw-docs/developers.zoom.us/docs/meeting-sdk/android/`.